"Who removed the warehouse network, and when?" A developer at a furniture importer wants a chat notification every time the addresses permitted to reach Claude change, and currently saves a copy each night to compare by eye.

The Compliance API's Activity Feed fits this. If the organization has set up the Compliance API, the feed records each range that a request adds to or removes from the IP allowlist, which the Admin API's beta endpoints (header `admin-ip-allowlist-2026-10-22`) can rewrite. A Claude Console organization without it has no record of who changed the list.

The notifier has a blind spot to cover. A write replaces the whole allowlist, so it can drop the address of the very system that reads the feed. That system then stops seeing events. It should raise an alert whenever it receives a 403, instead of logging the error and carrying on.